**Q: No telemetry collector configured. So Claude Code never runs the `telemetry.log` hook chain, correct?**

Not always; it depends on which plugins hook that event. The `sec-default` mod hooks `telemetry.log`, and when another plugin has a hook on it as well, the session raises its event records through the chain even with no collector set up. The skip you have in mind happens in a narrower case: where only the copy of `sec-default` built into Claude Code and the built-in telemetry plugin hook `telemetry.log`, a session with no collector skips that chain.